**Should I cancel and retry when no new thinking estimate shows up for a while?**

*I was going to add a watchdog to our Claude API client: no `estimated_tokens` for some seconds means the request is dead.*

Don't build the watchdog on that signal. The `estimated_tokens` values, which the `thinking-token-count-2026-05-13` beta header adds to streamed `thinking_delta` events, come at irregular intervals. A long gap between two estimates doesn't mean that the response has stalled, so your rule could cancel healthy requests.

Leave the last running total on screen until the next estimate arrives. If you keep a timer, reset it on every stream event, since the API sends events without text, such as empty `thinking_delta` events, to keep the stream open during thinking.